Folk musicians store tunes as plain-text notation, with whole tunebooks running to many lines inside a folder per region. The app's developer wants Claude to look at a single passage without the entire book, and has been cutting files into fragments by hand.

The `view` command of Claude's text editor tool (`str_replace_based_edit_tool`, provided through the Messages API) makes fragments unnecessary. With only a `path`, it reads the whole file. Adding the optional `view_range`, an array of two integers for the start and end lines, narrows it:

```json
{"command": "view", "path": "reels/tunebook.txt", "view_range": [120, 145]}
```

Lines are 1-indexed. The parameter is for files only, so a directory listing carries none:

```json
{"command": "view", "path": "src/"}
```

The application does the reading, and prepending line numbers to its results is essential for `view_range` to work well.